**How to connect Microsoft 365 to Claude for Government**

The Microsoft 365 connector lets Claude reach an agency's Microsoft 365 service from Claude Desktop. Three parties act in turn: an Entra administrator, a Claude for Government administrator, and each member.

*Part 1: the Entra administrator, in Microsoft Entra*

1. Register an application.
2. Approve the application's permissions.
3. Send two values to the Claude for Government administrator: the tenant ID and the client ID.

*Part 2: the Claude for Government administrator, in the web portal*

1. Open **Config**, the page that sets product behavior for the people you manage.
2. Under **Integrations**, expand **Microsoft 365**.
3. Paste the tenant ID and the client ID.
4. Look at **Azure cloud**. Leave it on Commercial unless your Microsoft tenant is in GCC High or DoD.
5. Compare **Access** with the permissions that were approved in Entra, and make sure the two match.
6. Save.

*Part 3: each member, in Claude Desktop*

Members connect Microsoft 365 themselves, using their own work account. From then on, Claude reaches only what that member can already open. If two colleagues have different access in Microsoft 365, Claude reaches different things for each of them.

The order of the parts matters because Part 2 depends on values that only Part 1 produces. An administrator who opens Config before the Entra application exists has no client ID to paste and no approved permissions to compare with the Access setting.